The head of a five-person recruiting agency has a complaint from his staff: every time an offer letter needs a signature, they have to stop what they are doing and switch to another program. He is looking through the Claude marketplace for an electronic signing option and wants to know whether any of them is aimed at a group like his.

The DocuSeal plugin states its audience directly. According to its Claude marketplace listing, it is "Built for teams that need fast, simple e-signatures without leaving their workflow." That description is the listing's own claim about whom the plugin is for. It matches the agency's problem because the listing says that the plugin's work happens through Claude: creating document templates, sending them for signing and tracking submission status. Recruiters who already work in Claude could handle their signature requests there.